**Collecting results for a whole eval dataset**

Evaluating a Claude prompt over a full dataset means processing every test case and gathering all of the outcomes in one place. A Python `for` loop does this by handing each test case to `run_test_case`, the function that gets Claude's output for one case and scores it, and appending whatever comes back to a `results` list. The Claude Academy course "Building with the Claude API" wraps this loop in a top-level function called `run_eval`.

```python
def run_eval(dataset):
    results = []

    for test_case in dataset:
        result = run_test_case(test_case)
        results.append(result)

    return results
```